# Design note: what Claude Managed Agents handles automatically around tool calls

An application built on Claude Managed Agents can leave out code for several situations that the platform covers itself. Three are worth knowing when planning an integration with MCP (Model Context Protocol) servers.

**Oversized results.** When a tool returns more than 100,000 characters, or roughly 25,000 tokens, the platform writes the output to a file in the session's sandbox. In place of the whole result, the agent gets a truncated preview and the path of the file, and it can call the `read` tool to see the full content. Nothing has to be configured for this. The limit is counted in characters, so the token figure is only an approximation. The rule covers built-in agent tools such as `bash` and `grep` just as it covers MCP tools.

**Bad credentials at startup.** Secrets for MCP servers are kept in a vault, the credential store attached to a session through `vault_ids`. If a vault credential turns out to be invalid for a server that the agent declares, session creation still succeeds. The MCP auth failure is described in a `session.error` event.

**Retrying authentication.** The platform tries the failed authentication again the next time the session moves from `session.status_idle` to `session.status_running`.

For the client, the practical consequence is to monitor the event stream for `session.error`. The response to the create call is not where an invalid MCP credential shows up.